**Decision guide: React hooks or direct helpers for MCP App theming**

An MCP App in Claude has to handle the host context, the object that carries Claude's theme, CSS variables and fonts, at two moments. The initial value becomes available from the `App` class's `getHostContext()` after `connect()` resolves. Later changes, such as a switch to dark mode, arrive through the `hostcontextchanged` event and include only the changed fields. The MCP Apps SDK offers two ways to cover both.

**If the widget is built with React**, use the hooks in `@modelcontextprotocol/ext-apps/react`. `useApp` creates the `App` instance and connects it. `useHostStyles` applies theme, variables and fonts, and applies them again on each `hostcontextchanged`.

```tsx
import { useApp, useHostStyles } from "@modelcontextprotocol/ext-apps/react";

function Widget() {
  const { app } = useApp({
    appInfo: { name: "my-app", version: "1.0.0" },
    capabilities: {},
  });
  useHostStyles(app, app?.getHostContext());
  return <div className="card">…</div>;
}
```

**If the widget is plain TypeScript**, call the helpers that those hooks wrap. You then own two details: guard each field, since any may be missing from an update, and add the listener before connecting so that no early update slips past.

```ts
import {
  App, applyDocumentTheme, applyHostFonts, applyHostStyleVariables,
  type McpUiHostContext,
} from "@modelcontextprotocol/ext-apps";

function applyHostContext(ctx: Partial<McpUiHostContext>) {
  if (ctx.theme) applyDocumentTheme(ctx.theme);
  if (ctx.styles?.variables) applyHostStyleVariables(ctx.styles.variables);
  if (ctx.styles?.css?.fonts) applyHostFonts(ctx.styles.css.fonts);
}

const app = new App({ name: "my-app", version: "1.0.0" });
app.addEventListener("hostcontextchanged", (changed) => applyHostContext(changed));
await app.connect();
const initial = app.getHostContext();
if (initial) applyHostContext(initial);
```

The `if (initial)` check applies the first context only when `getHostContext()` returns a defined value.